**Q: We haven't set `allow_auto_merge`, so a human always sees PR Steward's fix on a bot PR before it lands, yes?**

No. That key in `.claude/skills/steward/SKILL.md` only controls whether Claude Code's PR Steward starts by itself on a listed bot's pull request with GitHub's auto-merge on. A fix can merge before any person reads it in several cases, for example:

- `allow_auto_merge: true` is set.
- A person starts PR Steward on a pull request that has auto-merge on.
- Auto-merge is turned on after PR Steward starts.
- The bot merges its own pull requests.

Your GitHub branch rules decide whether the fix needs a review first. Require an approval, require a new one after a push, and keep the Claude GitHub App off the ruleset's bypass list.